Hannah is a junior developer in her first month on an agent team. She has been told that a tool the team uses in Claude Code contains 11 separate skills, and she worries about having to work out which one to call for each job.

With the MLflow Skills plugin, she can leave that choice to the plugin. It includes a dispatcher skill, whose job is to route MLflow requests automatically to the right specialist skill. Because of that routing, a user can ask Claude to work with MLflow in natural language.

In practice Hannah describes what she wants. She might type "evaluate my agent's response quality" one day and "fix this agent issue" the next, and the dispatcher directs each request to the matching specialist. MLflow 3.8+ is required.